**Jotform App Builder: No-Code Apps Built in Conversation**

Jotform App Builder is a connector in the Claude marketplace, listed at claude.com/marketplace/plugins/jotform-apps. Its purpose is building and managing no-code apps with AI, meaning apps that a person assembles without writing program code, and the work takes place directly in Claude.

The method that the listing describes has two stages. First the user describes what they want to build, and Jotform App Builder generates a ready-to-use app from that description. The user can then refine the result through conversation, asking in the chat for changes to the generated app.

Several kinds of work are possible in that chat, according to the listing. A user can customize layouts and add forms and widgets. The same user can manage users and permissions, configure payments and workflows, and publish and share the app. The listing states that all of this happens "without coding or leaving the chat."

Many use cases are named in the listing, and they can be sorted roughly by whom they serve. Some face inward, toward an organization's own people: internal tools, team workspaces, employee onboarding and business dashboards. Others concern customers and visitors, such as CRM apps, customer portals, booking systems, product catalogs and service directories. A third group centers on gatherings and communities, namely event apps, event registration, school apps and membership communities.